**Auto mode gave up on me halfway through a task. It said no safety verdict for 10 responses. Do I have to restart Claude Code?**

A restart isn't among the fixes. Claude Code's auto mode relies on a safety verdict from the server for the actions it reviews, and when response after response arrives without one, auto mode can end the turn with this message:

```text
Auto mode is unavailable — the server returned no safety verdict for the last 10 responses, so Claude stopped. Send a message to try again, or switch out of auto mode.
```

Send another message and Claude tries again, with the count of responses starting over. You can also leave auto mode, as the message suggests. This stop exists from v2.1.280 on; earlier versions never stopped the turn for this reason.